An accounting software company has an API with a very large number of operations, and Lena has to expose it to Claude. Meanwhile her friend Rafael is wrapping a tiny weather-station service with only a handful of actions. They compare notes on whether both projects should be organized the same way.

The MCP Server Dev plugin in the Claude plugin marketplace handles this decision inside its `build-mcp-server` skill. One phase of that skill's workflow selects a tool-design pattern for the MCP (Model Context Protocol) server, and it chooses between two: one-tool-per-action, or search+execute for large APIs. Lena's sprawling API is the kind of case that search+execute is named for, while Rafael's few actions could each get their own tool. The selection happens after the skill recommends a deployment model and before it picks a framework.